A mixed-lifetime request to the Claude API is charged for 2,000 cache read tokens, 5,000 1-hour cache write tokens and 1,500 5-minute cache write tokens. Those figures follow from three places in the prompt: the last cache hit at token 2,000, the last 1-hour `cache_control` block after it at 7,000, and the final `cache_control` block at 8,500. Claude prompt caching calls these positions `A`, `B` and `C`, billing `A`, `(B - A)` and `(C - B)` respectively. With no hits `A` is 0, and with no later 1-hour block `B` equals `A`.